Department heads at a furniture manufacturer keep describing the company's preparedness for AI as "decent" or "not great," and the program manager collecting their views needs a common scale. Anthropic's Enterprise AI Transformation Guide has one in its readiness matrix, where every dimension receives a score from 1 to 6. The scores fall into three levels: "Building foundation" covers 1-2, "Growing capability" covers 3-4, and "Transformation ready" covers 5-6. Each level comes with a short description to match against. For budget and resources, for example, project-based funding sits at 1-2, an established annual AI budget at 3-4, and a secured multi-year investment at 5-6. She can ask each head to choose the description that fits and pick a number in that range. With eight dimensions, totals run from 8 to 48.